**YUV conversion on the UI thread (Zoom Video SDK for Windows)**

YUV conversion concerns raw video frames, which the Zoom Video SDK for Windows provides in YUV420 format. The `video-sdk/windows` skill in the partner-built Zoom plugin (anthropics/knowledge-work-plugins) says that running this conversion on the UI thread causes poor video performance. Two solutions are offered: render with the Canvas API, or keep the conversion and move it to a worker thread.